**I want new images on my Claude Enterprise MCP tunnel with no gap. Do I just spin up the second Compose project?**

Not yet. New images begin with the "Upgrade to a new release" procedure, which sets the images and then sends you on to the no-gap steps for Docker Compose.

For an ordinary configuration change, the preparation is simpler: edit the files in `config/`, unless you've already done so. Either way, the change is in place before the second Compose project exists, since making it is the first step and starting the new proxy is the second. Bear in mind that the first project reads the same files when it restarts, so if a later check fails, undo or correct the edit immediately.